Omar's team already has a chat component that renders conversations in the Anthropic Messages API format. Now they are adding saved history from an agent built on the Claude Agent SDK for Python, and he wonders whether a new data model is required.

The stored messages follow the format he knows. `get_session_messages()`, part of `claude-agent-sdk` since v0.1.51, returns `SessionMessage` objects with three parts. `type` is either `"user"` or `"assistant"`, which tells the UI who is speaking. `uuid` identifies the individual message. `message` is a dict shaped like a Messages API message, with `role` and `content`.

```python
from claude_agent_sdk import get_session_messages

def to_rows(session_id: str, project_dir: str) -> list[dict]:
    return [
        {"id": m.uuid, "speaker": m.type, "message": m.message}
        for m in get_session_messages(session_id, directory=project_dir)
    ]
```

The `uuid` can also be passed to `fork_session()` as `up_to_message_id` to branch from that message.